Whoever is on rotation at a comic-book lettering startup opens the Cloud Storage browser each Friday and looks for new items to review. The startup serves Claude to publishers from Google Cloud and wants to retire that chore.

With Enterprise Frontier Safeguards (EFS, in beta), each bucket should have two Pub/Sub notifications, so that no Safety Case or Safety Notice is missed:

```bash
gcloud services enable pubsub.googleapis.com --project=BUCKET_PROJECT_ID

gcloud storage buckets notifications create gs://YOUR_BUCKET \
  --topic=efs-cases --event-types=OBJECT_FINALIZE \
  --object-prefix=review-cases/ --project=BUCKET_PROJECT_ID

gcloud storage buckets notifications create gs://YOUR_BUCKET \
  --topic=efs-cases --event-types=OBJECT_FINALIZE \
  --object-prefix=review-notices/ --project=BUCKET_PROJECT_ID
```

The first command enables Pub/Sub in the bucket's project. The other two differ only in prefix, and each new or updated file then sends a message to the `efs-cases` topic. Alerts reach the team once it creates a subscription for its ticketing or on-call tool.